# Reference Card: The Model String for Claude Sonnet 5.6 and Haiku 5.5 on Each Platform

An application that reaches Claude through several platforms needs the right model string for each. This Python lookup table covers two of the latest models.

```python
MODEL_IDS = {
    "claude_api":               ("claude-sonnet-5-6", "claude-haiku-5-5"),
    "claude_platform_on_aws":   ("claude-sonnet-5-6", "claude-haiku-5-5"),
    "google_managed":           ("claude-sonnet-5-6", "claude-haiku-5-5"),
    "google_anthropic_managed": ("claude-sonnet-5-6", "claude-haiku-5-5"),
    "microsoft_foundry":        ("claude-sonnet-5-6", "claude-haiku-5-5"),
    "amazon_bedrock":           ("global.anthropic.claude-sonnet-5-6",
                                 "anthropic.claude-haiku-5-5"),
}
```

**Claude API.** These IDs carry no date, which is the format from the 4.6 generation onward. Each is still a pinned snapshot, as every Claude model ID is, and the alias simply repeats it. An alias acts as a pointer to a dated ID only for models older than the 4.6 generation.

**Amazon Bedrock.** This is the only row that differs. Sonnet 5.6, Opus 5.6 (`global.anthropic.claude-opus-5-6`) and Fable 5.2 (`global.anthropic.claude-fable-5-2`) begin with `global.`, while Haiku 5.5 does not. A published Bedrock ID is the one for the bedrock-mantle endpoint, unless Bedrock serves the model only on bedrock-runtime, in which case it is the inference profile ID.

**Claude Platform on AWS.** Despite the AWS name, it takes Claude API IDs rather than Bedrock-style ones, using the dateless form wherever the Claude API has an alias.

**Claude Models on Google Cloud.** The Google managed and Anthropic managed offerings both match the Claude API IDs for the latest models.

**Microsoft Foundry.** What a request sends is the deployment name. Deployments default to the Claude API model ID, or to the alias when one exists, so the Foundry row is correct only while that default name is kept.